**How to follow tool changes from an MCP server**

These steps apply to an AI application that connects to a Model Context Protocol (MCP) server through an MCP client, using protocol version 2026-07-28.

1. Confirm that the server declared `"listChanged": true` in its tools capability. Tool list change notifications are available only from such servers.
2. Open a listen subscription for tool list changes. On the wire, this is a `subscriptions/listen` request whose `notifications` filter contains `"toolsListChanged": true`.
3. List the tools again each time an event arrives.
4. Store the new list in the application's tool registry, its record of the tools that are available.
5. Notify the LLM of its new capabilities if a conversation is active.

Steps 2 through 5 look like this in Python pseudo-code, where `client` is the MCP client and `app` is the AI application:

```python
# Pseudo-code for AI application notification handling
async def follow_tool_changes(client):
    async with client.listen(tools_list_changed=True) as sub:
        async for _event in sub:
            tools_response = await client.list_tools()
            app.update_available_tools(client, tools_response.tools)
            if app.conversation.is_active():
                app.conversation.notify_llm_of_new_capabilities()
```

The registry update runs on every event, while the call to `notify_llm_of_new_capabilities()` depends on `app.conversation.is_active()`.

Keep some polling in place next to this loop. The subscription tells the client when updates happen, which allows less frequent polling, but MCP gives no guarantee that each notification is sent or received, especially across transport reconnects.

Tools are only one use of the pattern. MCP notifications also reach other MCP primitives, so clients and servers can stay synchronized in real time on more than the tool list.